A toy manufacturer's internal tools developer sketches a plan with one Azure key for the design department and another for sales, each rotated out for a new one later. Claude Enterprise doesn't work that way. Its customer-managed encryption key (CMEK) applies to the whole organization, and only one key can be added.

The choice is also final. Adding the key can't be undone: it can't be removed from the organization or replaced with a different one. If the key is deleted from Azure Key Vault, Anthropic can't recover the data it protects. The developer therefore settles on a single key before an Owner or Primary Owner adds it in claude.ai. Claude Platform differs on scope, since there a key is attached to a workspace, though that attachment is just as permanent.